A cron job renews an access token every so often so that a podcast-production agent can keep reaching the studio's calendar, an MCP server with OAuth sign-in. The same agent uses a second MCP server for transcripts, which only asks for one fixed token. The developer wants to retire the cron job and keep both secrets in one place.

A vault in Claude Managed Agents (beta) is a store of credentials that Anthropic manages for the developer, and its MCP credentials come in two forms. OAuth credentials have auto-refresh, which replaces the home-made renewal for the calendar. Static bearer tokens suit the transcript server's fixed token. Each one is created as its own credential with `POST /v1/vaults/{vault_id}/credentials`, sent with `anthropic-beta: managed-agents-2026-04-01`. The session then receives the vault through `vault_ids`.